`cmek_preserve` is a preservation record in Claude Platform's Access Transparency feature, which otherwise reports human access to an organization's data by Anthropic personnel. CMEK stands for customer-managed encryption key. The record is generated when automated processing initiates content preservation, and it is the one Access Transparency event that automated processing can initiate. Automated processing does not generate `anthropic_access` events, which are reserved for human views.